**`~/.mcp-inspector/secrets.json`: the MCP Inspector's automatic plaintext file**

`~/.mcp-inspector/secrets.json` is where the MCP Inspector puts credentials, without being asked, on a host where its OS keychain probe fails. Such hosts include Linux lacking libsecret or a running Secret Service, headless servers and SSH sessions with no D-Bus session, and Android/Termux. The file is unencrypted unless you supply a key. Mode `0600` blocks other non-root users only. Root can read it, backups and copies of your home directory contain it, and any program running as you has access, including the stdio servers that the Inspector launches.